Suppose you deploy an MCP tunnel on Claude Platform, a research preview feature, and it fails to connect. The usual explanations are a token problem or a network block. The `TUNNEL_TOKEN` may be unset, past its expiry, or pasted with an error, or a firewall may be stopping outbound TCP/UDP to the tunnel edge on port 7844. Before investigating inner TLS or upstream routing, which are later layers, open the logs of cloudflared, the component that connects out to the edge.